**`billing:attribution` alone: recovery by repeat approval**

`billing:attribution` is an OAuth scope in Linked billing (Claude Platform OAuth, beta). Whether it was requested alone decides how to recover when a code exchange timed out, the customer ended up linked, and the response with the connection ID and OAuth tokens was lost. With that scope alone, send the customer to approve again with the same scope, which returns the same connection ID and a new access token. If `offline_access` was also requested, follow the procedure for linking a customer again.